Marguerite leads a customer support team at a travel agency. Her agents jot down what was said on each call in Zoho CRM, and she also looks after the team's own accounts in the system. She asks whether both jobs are covered by the Zoho CRM MCP server, the tool set listed in the Claude marketplace.

Both are. Notes have three tools: Create_Notes, Update_Notes and Delete_Notes, for adding, revising and removing them. Users have four: Get_Users and Get_User for retrieval, and Update_Users and Update_User for changes, each pair in a plural and a singular form.

For Marguerite, call write-ups fall under the three note tools, and looking up or changing a teammate's details falls under the four user tools. She can add the server from claude.com/marketplace/plugins/zoho-crm.